**Scope of the browser toolset's overhead figure**

The browser use tool's overhead of about 6,600 input tokens, measured for `browser_toolset_20260801` with default members, accounts for the browser toolset and nothing else in the `tools` array. When the same Claude request also declares the computer use tool, the bash tool, the text editor tool or tools you define yourself, each one brings token costs of its own, documented on that tool's page.